**`CLAUDE_CODE_ENABLE_GATEWAY_MODEL_DISCOVERY` in Claude Code 2.1.257**

This environment variable turns on gateway model discovery, which supplies entries for Claude Code's `/model` picker:

```
CLAUDE_CODE_ENABLE_GATEWAY_MODEL_DISCOVERY=1
```

Claude Code 2.1.257 (September 1, 2026) made two changes to it. Discovery began to run even with `CLAUDE_CODE_DISABLE_NONESSENTIAL_TRAFFIC` set, on the grounds that it only queries your gateway. Discovered entries could also display a `description` supplied by the gateway, while entries lacking one continued to read "From gateway".